**I'm an Owner, not an engineer. After revoking an exposed connect token, what's left on my plate?** *Our Claude Enterprise MCP tunnel runs on one cluster and two hosts, and I think all of them used it.*

You issue the replacements. Open the tunnel's page from **Organization settings > Tunnels** in claude.ai and, under **Connect tokens**, create one token for each cluster or host that used the leaked one. In your case that comes to three if all of them used it. Send the tokens through your secrets manager to the engineer who runs the tunnel stack, and the engineer deploys each one. Any cluster or host that used the revoked token is disconnected until its new token arrives. Before this step, you and the engineer also check the tunnel's certificates and tokens for anything unknown.